**I'm building a Zoom bot that answers slash commands but also has to look things up in Team Chat. Is there a reference example for doing both in one app?**

Yes. The Zoom plugin in the partner-built folder of Anthropic's knowledge-work-plugins repository has a rivet-sdk skill, and that skill includes an example titled "Multi-Client Pattern (Two Modules, Two Ports)". It is intended for the case of combining chatbot command handling with Team Chat API lookups in a single Zoom Rivet app. The app creates two clients, a `ChatbotClient` that handles slash commands and a `TeamChatClient` that makes the API calls, and gives each one its own port.